`client.organization.service_accounts`, `client.organization.federation.issuers` and `client.organization.federation.rules` are the Anthropic Python SDK's entry points to the Admin API endpoints for Workload Identity Federation. They manage service accounts, identity-provider registrations and federation rules, in that order. TypeScript spells the first one `client.organization.serviceAccounts`. Go and C# capitalize the names: `client.Organization.ServiceAccounts`, `client.Organization.Federation.Issuers` and `client.Organization.Federation.Rules`. The `ant` CLI exposes them as `ant organization:service-accounts`, `ant organization:federation:issuers` and `ant organization:federation:rules`.

```python
client = anthropic.Anthropic()

service_accounts = client.organization.service_accounts.list()
```